Citations is a Claude API capability that allows Claude to provide source attribution for information, meaning that Claude can indicate where the information came from. Anthropic launched citations on January 23, 2025. Two document types arrived in the Messages API that same day: plain text documents and custom content documents.